Tomás, a data analyst working through Anthropic's StockPilot workshop (repository anthropics/cwc-workshops), opens a file of vendor prices and finds no delivery times there. He wants to know how the agent is supposed to see cost and speed together for one product.

The workshop's `supplier-selection` skill has Claude gather candidates in two steps, because the information sits in two files. First, Claude reads `/mnt/user/data/supplier_catalog.csv` and keeps only the rows that match the SKU, the product's identifying code. Each remaining row gives a candidate's `supplier_id`, `unit_price` and `min_order_qty`. Second, Claude joins those rows with `/mnt/user/data/suppliers.csv` on `supplier_id`, which adds `lead_time_days` and `reliability`.

After the join, every candidate for that SKU has a price, a minimum order quantity, a lead time and a reliability value. The delivery times Tomás was missing come from the second file.